The roi-attribution skill in the Common Room plugin starts from one premise: every customer defines "pipeline", "won" and "touched by Common Room" differently. For that reason it calls the definitions the deliverable. Its instruction to Claude has two parts. Claude is to agree the definitions with the customer before computing anything, and it is to repeat those definitions alongside every number it reports.